**One user's path from Claude Free to Claude Ultra**

This sequence follows a hypothetical user through Anthropic's four individual Claude plans, using the terms on Claude's pricing page.

**Stage 1: Free.** The user can chat on web, iOS, Android and Desktop, keep up to 5 projects, and use web search, voice mode, memory, skills, user preferences and incognito chats. Artifacts, connectors, desktop extensions, and file creation and editing with code execution are included, as are Claude Design, Docs, Sheets, Slides and Whiteboards. Both the 5-hour limit and the weekly limit read "Limited". The Fable model, usage credits and priority access at high traffic times are all absent.

**Stage 2: Pro.** Both limits become 1x. Usage credits are now available, and they are the route to Fable on this plan. Priority access is still not included.

**Stage 3: Max.** The 5-hour and weekly limits each rise to 5x. Fable can use 50% of weekly limits, and priority access at high traffic times begins.

**Stage 4: Ultra.** A verified account has no 5-hour limit, while the weekly limit is 10x. Fable stays at 50% of weekly limits, and priority access and usage credits continue.

At every stage, the model chosen, chat length and file size determine how fast a limit arrives.

Organization plans treat these items differently. Team allows Fable 50% of weekly limits on premium seats and offers usage credits. Enterprise includes Fable and lists usage credits as not applicable. Team and Enterprise both have priority access.